A role labeled read-only can still carry read access to disks on Google Cloud, so such roles need the same review as any other. Reading disks is one of the rights withheld to protect the VM and disk of the self-hosted Agent Proxy for Claude Code. The review covers every level between the organization and each VM's disk and service account, and the account under review is the proxy's Google Cloud identity.